A school-timetabling assistant runs on a lower-cost Claude model and handles routine slots well. It gets stuck only when two teachers, one lab and an exam week collide. The developer does not want to pay for a top-tier model on every easy step.

The advisor strategy on Claude Platform targets this pattern. It is a multimodel option in which the lower-cost model consults a second model, the advisor, for cases where it stalls only on hard decisions.

An advisor can help only when your model actually consults it, so two measurements come first. Price the advisor's model alone at low effort, which gives the figure to compare against. Also measure the consult rate, meaning how often the timetabling model turns to the advisor. Multimodel levers are narrower than prompt caching and trade cost for intelligence.